Before launch, the founder of an expense-tracking app needs a spreadsheet line for reading receipt photos with the Claude API. The developer has only per-million-token prices and no per-picture figure.

The estimate is the image's visual-token count multiplied by the model's per-token input price. Visual tokens are 28×28-pixel patches, and a 1000x1000 px receipt takes 1,296 of them.

- Claude Haiku 4.5, on the standard resolution tier, costs $1 USD per million input tokens. One thousand such receipts come to about $1.30 USD.
- Claude Opus 5.6, on the high-resolution tier, costs $4 USD per million input tokens. The same thousand cost about $5.18 USD.
- At 3840x2160 px, each photo uses 4,784 tokens on Claude Opus 5.6, so 1,000 images run to about $19.14 USD.

These amounts cover the images alone. For another model, the developer applies the same multiplication with that model's input price.